Tomás, who builds a Rust tool for summarizing support tickets, set `ANTHROPIC_PROFILE` to his team's profile, yet the program behaves as though the variable did not exist. His shell startup file still exports an old `ANTHROPIC_API_KEY`.

That leftover variable explains the symptom. In the Anthropic Rust SDK, the builder's `build` method falls back to its credential search only when both `ANTHROPIC_API_KEY` and `ANTHROPIC_AUTH_TOKEN` are unset. The search covers the profile named by `ANTHROPIC_PROFILE`, then a workload identity described by environment variables, then the active profile. Having either one of the two variables set is enough for `build` not to use this search.

Tomás clears both before he runs the tool:

```sh
unset ANTHROPIC_API_KEY ANTHROPIC_AUTH_TOKEN
export ANTHROPIC_PROFILE=team
cargo run
```

With both gone, and no credential or authentication header supplied another way, `build` uses the `team` profile.